**Questions and answers: posting times and the Metricool plugin in the Claude marketplace**

*What is Metricool Social Media Management?*
It is a plugin in the Claude marketplace that offers guided skills for Metricool in Claude. With them a user can schedule a first post, read how their social accounts did in the last 30 days, and find the best times to post on each network.

*Who makes it, and what does its developer tier mean?*
Metricool Software S.L. makes the plugin. Its developer tier is Verified, the label that the marketplace gives to plugins from developers whose identity Anthropic has verified.

*Which skill handles posting times?*
The skill named metricool-best-time does. It gives the best days and hours to post on each of the user's networks, and that information comes from Metricool.

*How many time slots does metricool-best-time show?*
Three per network. The skill lists the top three slots for each network, and it states them in the time zone of the brand.

*Does the skill go beyond listing times?*
Yes. Besides showing the slots, metricool-best-time offers to schedule a post in the top one.